# Choosing an optional section for a Claude cookbook

The cookbook-audit skill, which Claude uses to audit notebooks in Anthropic's claude-cookbooks GitHub repository, names seven optional sections that a notebook may contain beyond its introduction, setup, main content and conclusion. An author holding extra material can match it to a heading by asking what the material does.

**Does it explain why the technique operates as it does?** A brief account of the underlying mechanism goes under How It Works.

**Does it help a reader judge whether the approach fits?** Appropriate use cases and contexts belong in When to Use This.

**Does it warn about something?** Caveats, failure modes and constraints have their place in Limitations & Considerations.

**Does it fix a problem that readers often meet?** Common issues and their solutions make up Troubleshooting.

**Does it show another route or build further?** Alternative approaches and extensions go under Variations.

**Does it concern optimization?** Performance Notes is the heading for optimization considerations.

**Does it point somewhere else?** Links to relevant docs, papers or deeper explanations are gathered in Further Reading.

Two of these headings can look alike. Limitations & Considerations states where an approach is constrained or can fail, while Troubleshooting supplies solutions to issues that commonly arise. How It Works and Further Reading also differ in depth: the first is defined as brief, and the second links out to deeper explanations.

The full set, in the order the skill gives it, is How It Works, When to Use This, Limitations & Considerations, Troubleshooting, Variations, Performance Notes, and Further Reading. All seven are optional.